Nine headed parts in a fixed sequence make up the teacher's view of a differentiated math lesson: Learning Objective first, then Differentiation Overview, Tier Design, Formative Check, Anchor Activity, Flexible Grouping, Why this works (1), Why this works (2), and finally Next Steps. Above them sits a header giving the standard verbatim, the grade, the duration in minutes, the curriculum (IM, for Illustrative Mathematics, or General) and the learner needs. This layout is the `teacher_plan` outline in the math reference of the `k12-lesson-differentiation` skill in anthropics/k12-teacher-skills.